Clio, the privacy-preserving analysis system at Anthropic, focuses all of its insights on broad, aggregate patterns when it is used for research or for aggregate product-usage analysis. In those uses it never analyzes the behavior of any specific individual or customer. The condition matters, because Anthropic also runs a different, safety-focused version of Clio whose results can be linked back to individual accounts.